`--keep-data` on `claude plugin uninstall` preserves a Claude Code plugin's data directory, `~/.claude/plugins/data/<id>/`. It matters when removing the plugin's only remaining installation, which otherwise deletes the options, secrets and data directory. Selecting **Yes, uninstall and keep its data** when `/plugin` asks has the same effect on the directory. The directory also remains when another installed plugin uses the same folder, such as one whose ID differs only in letter case.

```bash
claude plugin uninstall formatter@my-marketplace --keep-data
```